**Q: Messy one here. A rival product carries our logo, looks almost identical to ours, and an ex-employee launched it. Can the infringement-triage skill roll all that into one analysis?**

It is told not to. The ip-legal `infringement-triage` skill in Anthropic's claude-for-legal repository uses almost exactly this scenario to show that one set of facts can implicate several rights. The logo raises trademark. The near-copy raises possible patent, copyright on the packaging and possible trade dress. The former employee raises trade secret. When more than one right is in play, Claude is instructed to run a separate triage for each and not to mash them together, because every right has its own factors, jurisdictional rules and remedies.